A design can reach Claude as a screenshot or as its actual structure and styling. One plugin listing in the Claude marketplace says that Claude gets the second on its canvas, and it explains why: the product underneath is made of real HTML and CSS. The listing belongs to Wonder, and it states that Claude "works with the actual design structure and styling instead of screenshots."